**An entry in `/mcp` that nobody added**

Oluwadamilare Kapoor opens `/mcp` in Claude Code to review his MCP servers and spots `claude.ai Claude Docs`. He never set it up, and his organization's Owner says she didn't either.

Anthropic supplied it. Most claude.ai connectors (MCP servers added in claude.ai) come from a user or an Owner, but Anthropic provides some itself. On accounts where Claude Docs is available, this one is listed with no setup at all.

Claude uses it when asked for a document meant for other people. If Oluwadamilare asks for a design write-up to share with the product team, that request is the kind it serves.

Should he prefer not to have it, this connector can be turned off by itself, leaving his other connectors in place. Like other claude.ai connectors, it loads only under a claude.ai subscription login.